Claude Mythos Preview, Claude 4.7 or earlier models, and Microsoft Foundry deployments hosted on Azure never receive images from Model Context Protocol (MCP) tools. The MCP connector (beta) of the Messages API always omits them there, even with the `mcp-client-2026-11-21` header, and supplies a `text` block instead. Fallback is a weaker case: the API can leave out an image that the tool returns after a fallback model takes over.